**Grant admin consent** in Microsoft Entra undoes a revoked permission for Claude's Microsoft 365 connector, and opening one of the connector's admin consent links does the same. Neither option restores a single permission alone. Each approves every permission the connector requests, including others that were revoked on purpose. After using either one, the administrator revokes again whatever they want to leave out.